**New to GCP here. What do I need in place before pointing Claude Code at Vertex AI?**

Vertex AI is now called Google Cloud's Agent Platform, and Claude Code has five prerequisites for it:

1. A Google Cloud Platform (GCP) account that has billing turned on.
2. A GCP project in which Google Cloud's Agent Platform API is enabled.
3. Access to the Claude models you intend to use, such as Claude Sonnet 4.6.
4. The Google Cloud SDK, `gcloud`, both installed and configured.
5. Quota allocated in the GCP region you want to use.

With those ready, you can configure Claude Code either through its login wizard or manually with environment variables. Claude Models on Google Cloud (Anthropic managed) is a different offering with separate setup steps.